**Does the Claude Academy small business course talk about where AI goes wrong, or is it all upside?**

Limits are part of the curriculum. "AI Fluency for small businesses" teaches you to recognize both the capabilities and the limitations of generative AI, and it names hallucinations and knowledge cutoffs among them. The purpose is to help you set realistic expectations for business use. One lesson, in the part titled "How AI works", builds a working mental model of what today's AI can and can't do reliably, so you understand why those limits matter when you put AI to work in your business.